**New to Claude Code here. What does a /goal run actually look like in the terminal? Has Anthropic shown an example?**

Anthropic included an illustration in the Claude changelog entry for the `/goal` command, which accepts a completion condition and keeps Claude working across turns until that condition is true. The picture shows a Claude Code terminal with this command entered:

```
/goal the tests pass
```

Here "the tests pass" is the completion condition. In the illustration the goal first appears as not yet met, and afterward the terminal reads "Goal achieved".